A chat alert that Noor built for her engineering team announced that a workspace's API spending cap had been raised to $50,000. The real figure was $500, and her manager wanted to know why the message was a hundred times too large.

Her bot reads `workspace_spend_limit_updated` activities from `GET /v1/compliance/activities`, the activity feed of Anthropic's Compliance API. That activity type records a change to the amount of a workspace-level API spend limit. Noor had trusted the `_usd` suffix and printed the number as dollars. In fact, `limit_usd` (the threshold after the change) and `previous_limit_usd` (the threshold before it) are both expressed in USD cents. A `limit_usd` of 50000 therefore means $500.

The fix is to divide each value by 100 before showing it as dollars. Because both fields are optional and may be null, the bot has to check for a number first.